Testing an analytics agent means covering both the questions stakeholders ask most and the less common ones across a domain. Anthropic's data team, writing on June 3, 2026, handles the frequent ones with question/answer pairs that Claude generates automatically and people then validate; it calls these dashboard-based evals. The remainder comes from giving Claude roadmaps, table docs and similar business context so it can produce plausible questions, which the team names long tail evals. Whenever a stakeholder corrects the agent in a thread, that correction becomes a candidate for the eval set too.